**Testing a plugin marketplace without installing plugins**

To learn why a plugin catalog won't load in Claude Desktop on 3P, which of its plugins would be skipped, or which per-plugin installation levels do nothing, an administrator can have the app fetch the marketplace as a check only. No plugin gets installed during this fetch. The check requires Claude Desktop 20.3155.0 or later and runs from the marketplace's entry in the in-app configuration window, through the **Validate** button.